# Anthropic's Data Processing Addendum and the Commercial Terms of Service

Two abbreviations come up whenever Anthropic's commercial agreements are discussed. DPA is short for Data Processing Addendum, and SCCs is short for Standard Contractual Clauses. Anthropic's DPA comes with SCCs, so a reference to Anthropic's DPA is a reference to the addendum together with those clauses.

The addendum is tied to a larger agreement. Anthropic's Commercial Terms of Service incorporate the DPA, SCCs included, and they do so automatically. The text of the DPA can be viewed by anyone who wants to read what has been incorporated.

Whether this arrangement is the relevant one depends on the kind of product in use. Anthropic distinguishes two families:

- **Commercial products**, for example Claude for Work and the Claude API.
- **Consumer products**, for example Claude Free and Claude Pro.

The statement that the DPA is built into the Commercial Terms of Service, and accepted along with them, is guidance for the commercial family. A company that uses Claude for Work or builds on the Claude API directly with Anthropic falls under it. Someone on Claude Free or Claude Pro is using a consumer product, and Anthropic addresses those products in separate guidance.

One exception depends on how Claude is reached. When Claude is used through a third-party platform or service provider, that platform's terms of service govern the use.